**Q: My bot built on the Zoom Meeting SDK for Windows writes raw video frames to disk. What ffmpeg invocation turns that file into an MP4?**

The zoom-meeting-sdk-windows skill, which ships in the partner-built Zoom plugin in anthropics/knowledge-work-plugins, converts raw YUV video to MP4 like this:

```cmd
ffmpeg -video_size 1280x720 -pixel_format yuv420p -f rawvideo -i output.yuv -c:v libx264 output.mp4
```

The three flags before `-i output.yuv` describe the input, which has no header: the frame dimensions, the I420/YUV420 planar pixel format, and raw video with no container. After the input, `-c:v libx264` names the video encoder and `output.mp4` is the result. The skill uses 1280x720 as its example frame size, so set `-video_size` to the dimensions you actually captured.